**Huge budget for a long agent run returns a context window error**

*I read that the interleaved thinking beta frees the budget from the `max_tokens` rule, so I treated it as unlimited and typed in an enormous number. The Claude API responded:*

```text
`thinking.budget_tokens` should not exceed maximum possible tokens in the context window.
```

The budget isn't unlimited. The check against `max_tokens` applies when interleaving isn't in effect, but the `interleaved-thinking-2025-05-14` beta, which lets Claude think after tool results on models where interleaving works, comes with its own ceiling: the model's context window. An extended thinking budget larger than that window returns this 400 `invalid_request_error`.

Reduce `budget_tokens` so that it's equal to the context window size of your model or smaller.